**Running your own code at set moments of an Agent SDK run**

An agent built with the Claude Agent SDK moves through its turns without handing control back to your code, because tool results feed straight back to Claude. Applications that need to act partway through, such as just ahead of a tool call, right after a tool's output comes back, or at the point where the agent is done, use callbacks tied to those moments. The SDK calls these callbacks hooks, and they exist in both its Python and TypeScript packages.